# Porting memo: moving an MCP-wrapping worker off Python

Our self-hosted sandbox worker for Claude Managed Agents (beta) connects to an internal MCP server and serves its tools as custom tools. It is written in Python today. This memo lists what changes in a port.

**Worker helpers.** The prebuilt `EnvironmentWorker` ships in Python, TypeScript, and Go only. In each, the worker converts the MCP tools and registers them next to the built-in toolset.

| Role | Python | TypeScript | Go |
| --- | --- | --- | --- |
| Convert MCP tools | `async_mcp_tool()` | `mcpTools()` | `mcp.NewBetaTools()` |
| Built-in toolset | `beta_agent_toolset_20260401()` | `betaAgentToolset20260401()` | `agenttoolset.BetaAgentToolset20260401()` |

**Dependencies.** The converters are the Anthropic SDK's client-side MCP helpers, which produce the runnable tools a worker accepts and need an MCP SDK installed beside the Anthropic SDK. Our current line is `pip install "anthropic[mcp]" "mcp>=1.24"`. TypeScript replaces it with `npm install @modelcontextprotocol/sdk`, and Go with `go get github.com/modelcontextprotocol/go-sdk`.

**Authentication to the MCP server.** Credentials are set on an option handed to the MCP transport. Python's `http_client` becomes `requestInit` in TypeScript and `HTTPClient` in Go.

**Other languages.** These have an MCP SDK and a credentials option, but no `EnvironmentWorker`:

| Language | Install | Credentials option |
| --- | --- | --- |
| C# | `dotnet add package ModelContextProtocol` | `AdditionalHeaders` |
| Java | `com.anthropic:anthropic-java-mcp` | `.customizeRequest()` |
| PHP | `composer require mcp/sdk` | `headers` |
| Ruby | `bundle add mcp faraday event_stream_parser` | `headers` |
| Rust | `cargo add rmcp --features client,transport-streamable-http-client-reqwest` | `.custom_headers()` |

A port that keeps the prebuilt worker therefore targets TypeScript or Go.